Priya leads on-call for a team that handles online payments. She has read that Anthropic's On-Call Kit came out of building a CI on-call with Claude, and she doubts it can help when her alerts concern card declines, not broken builds.

The kit's repository, anthropics/oncall-kit, addresses that doubt in the directory `examples/run1-webshop`. It holds a complete, fictional setup run for a `#checkout-oncall` channel at a made-up web shop, along with the artifacts that the setup phases produced. The example covers a payments and checkout on-call and is deliberately not about CI. Its purpose is to show that the kit discovers a team's own failure classes instead of assuming CI's. The fictional shop ended up with `card-declines`, `webhook-lag` and `checkout-latency`. Priya should also know that the kit is a reference implementation, not maintained and not accepting contributions.